Delete RBAC Group Claude Code Managed Settings is an operation in the beta Claude Code Managed Settings API, and it has two effects. It deletes the Claude Code managed settings of the RBAC Group identified by `rbac_group_id`, and it also removes that group from `rbac_group_order`, the organization's RBAC Group order.

```
DELETE /v1/organizations/claude_code/managed_settings/rbac_groups/{rbac_group_id}
```